Three numbered triggers say when the sample ShopCo skill in Anthropic's `data` plugin applies: "(1) Revenue and order metrics, (2) Customer behavior and retention, (3) Product performance", introduced by the words "Use when analyzing ShopCo data for". The same text identifies the fictional company and its warehouse, Snowflake, and says that the skill supplies context for querying e-commerce data. All of this is the `description` field of the frontmatter, which is paired with `name: shopco-data-analyst` in the example skill generated by `data-context-extractor`.